**I keep one shell open for Claude's bash tool, but my Python code waits forever for the output to end. How do I know a command has finished?**

Print a sentinel, a marker line echoed after each command. A pipe connected to a live bash process never reports end-of-file, so the session behind the Claude API's bash tool needs its own signal. Generate a unique marker for every call, write the command followed by `echo` of the marker, flush, and read until the marker appears. Here `process` is your `subprocess.Popen` shell, opened with piped stdin and stdout and `text=True`:

```python
import uuid

def execute_command(process, command):
    sentinel = f"__CLAUDE_BASH_DONE_{uuid.uuid4().hex}__"
    process.stdin.write(f"{command}\necho {sentinel}\n")
    process.stdin.flush()

    output = []
    for line in process.stdout:
        if sentinel in line:
            break
        output.append(line)
    return "".join(output)
```

A command that never completes still blocks this loop, so add a timeout too.